**Everyone tells me to click "Share," but my Claude artifact has a "Publish" button. Am I missing something?**

You have a legacy artifact, one made in a chat. Legacy artifacts show "Publish" on Free, Pro, Max, and Ultra plans, or "Share & copy link" on Team and Enterprise plans, instead of "Share."

On Free, Pro, Max, or Ultra, open the artifact, click "Publish," then copy the public link and send it. Publishing also adds the artifact to Artifacts (claude.ai/artifacts), so you can find it outside the original chat.

On Team or Enterprise, open the chat artifact, click "Share," then click "Share & copy link." Viewers there also get access to that chat's attachments and files, so check for sensitive documents first.